Nobody watches the overnight job at an orchard's packing plant, where `claude-opus-5-5` copies fruit grading totals between two desktop programs. The developer wants to switch off the step that makes the model verify suspicious on-screen instructions, since no one is awake to answer, and is hunting for a request setting to do it.

That step comes from the prompt injection classifiers of Claude Platform's computer use tool. They run automatically, scanning what the tool returns (screenshots, for example) for planted commands, and on a flag they steer the model to check whether the instruction really came from the developer.

This extra protection isn't ideal for every use case, and one without a human in the loop is an example. Opting out is done by contacting support at https://support.claude.com/en/. Precautions such as a dedicated minimal-privilege virtual machine or container and a domain allowlist still matter for this job.